There are two ways to narrow a web tool's reach in Claude Managed Agents, and each tool entry picks one. A developer who knows the needed sites can confine the tool to them; one who only wants certain hosts excluded can list those. Since `web_search` and `web_fetch` each carry their own list in the `configs` array of `agent_toolset_20260401`, filtering one leaves the other's list untouched. Confinement uses `allowed_domains`, exclusion uses `blocked_domains`, and the two are mutually exclusive on the same entry.